A bootcamp instructor, Hana, is choosing sample code for a class that knows TypeScript. She wants something with one clearly named component that students can locate and read, and she doesn't want to hand them a project in a language they haven't studied.

The email-agent demo in the anthropics/claude-agent-sdk-demos repository matches the language requirement. Version 1.0.0, dated 2025-08-01, was implemented in TypeScript, and it included a class named `EmailSearcher`. That release was the first version of the Email IMAP Search Script. Hana can tell her students to search the demo for the identifier `EmailSearcher` and start reading there. The same release also shipped API documentation and unit tests for that class, which gives students two more places to see it described and exercised.